`context-management-2025-06-27` is the beta header value that enables context editing, a beta feature of the Claude API. With the Anthropic TypeScript SDK (`@anthropic-ai/sdk`), the value is passed as a string in the `betas` array, and the request goes through `client.beta.messages.create()`. The remaining fields in this example are the usual `model`, `max_tokens` and `messages`.

```typescript
const client = new Anthropic();
const response = await client.beta.messages.create({
  model: "claude-opus-5-6",
  max_tokens: 1024,
  messages: [{ role: "user", content: "Hello, Claude" }],
  betas: ["context-management-2025-06-27"]
});
```